Before moving her group's instrument exports into a shared standard format, a core facility manager asks what tends to go wrong, so she can brief the technicians.

The ASM schema overview, part of the instrument-data-to-allotrope skill in Anthropic's bio-research plugin, lists three common issues in converting instrument data to the Allotrope Simple Model (ASM), a JSON-based standard for laboratory data. The first is missing fields: not every instrument export contains every ASM field, and the overview says to report completeness. The second is unit variations: instruments may format units differently, and the allotropy library normalizes them, for example turning "cells/mL" into "(cell/mL)". The third is date formats: ASM uses ISO 8601, as in `2024-01-15T10:30:00Z`.

Her briefing therefore covers gaps in the data, the way units are written, and timestamps.